Comparing a fixed thinking budget against adaptive thinking on a single model requires a model that takes both. On Claude Platform, three do: Claude Sonnet 4.6, Claude Opus 4.6, and Claude Mythos Preview. The fixed-budget side is extended thinking, and its support on the two 4.6 models carries a deprecated label. Trying the same comparison on a model without extended thinking fails, because thinking type `"enabled"` returns a 400 error there.